**Delete Skill on Google Cloud (Anthropic managed)**

For Google Cloud (Anthropic managed), the beta Delete Skill endpoint is served from `claude.googleapis.com`. The URL contains the project, the location `global` and the workspace, followed by `/invoke/v1/skills/$SKILL_ID`. Authentication uses a bearer token printed by `gcloud auth application-default print-access-token`.

```bash
curl https://claude.googleapis.com/v1/projects/$ANTHROPIC_GOOGLE_CLOUD_PROJECT/locations/global/workspaces/$ANTHROPIC_GOOGLE_CLOUD_WORKSPACE_ID/invoke/v1/skills/$SKILL_ID \
    -X DELETE \
    -H 'anthropic-version: 2026-10-21' \
    -H "Authorization: Bearer $(gcloud auth application-default print-access-token)"
```